**`tool_use_id` or `custom_tool_use_id`: which one for a custom tool?**

*I keep seeing both names in Claude Managed Agents TypeScript code for the same custom tool call. Are these two different IDs I need to track?*

There is one ID under two field names. Both reply events point to the `id` of the `agent.custom_tool_use` event, and the field name depends on which reply you are sending. The approval decision, `user.tool_confirmation`, uses `tool_use_id`. The tool's output, `user.custom_tool_result`, uses `custom_tool_use_id`.

```typescript
const confirmation = { type: "user.tool_confirmation", tool_use_id: event.id, result: "allow" };

const result = {
  type: "user.custom_tool_result",
  custom_tool_use_id: event.id,
  content: [{ type: "text", text: "All 42 tests passed." }],
};
```

Each goes in the `events` array of a `client.beta.sessions.events.send` call, with the confirmation sent first.